**A file's editor can alter its Purview label before an Inference hooks check**

Whoever is able to edit a document can also strip its Microsoft Purview label or swap in another, because the label is nothing more than text stored inside the file. This limits what an AI security server learns when Anthropic sends it a file frame for an upload, under the beta file checks of Inference hooks for Claude Enterprise. The server sees the file's own statement about its labels, and that statement arrives in the `file.sensitivity_labels` object.